To work out which Claude request belonged to which itinerary, a developer at a rail-travel planner has been matching timestamps across separate records by eye.

OpenTelemetry can put them in one trace, a tree of spans in which each span is the timed record of an operation. Claude API spans join an application's own traces when the Anthropic TypeScript SDK is called from inside one of the application's spans. Three levels result: the application span contains the SDK span, and the SDK span contains the API span.

```typescript
await tracer.startActiveSpan("plan_itinerary", async (span) => {
  try {
    await client.messages.create({
      model: "claude-opus-5-6",
      max_tokens: 1024,
      messages: [{ role: "user", content: "Plan a three-day rail trip" }],
    });
  } finally {
    span.end();
  }
});
```

`tracer` comes from `trace.getTracer("my-service")`. The startup code also registers a context manager, which lets SDK spans nest, and a propagator, which the SDK uses to send `traceparent` and `baggage`.